Seeing `the model request failed with status 400` on each turn of an existing session, after a rollback of self-hosted Claude Managed Agents to 0.16.x or an earlier release, means that your model provider is one other than the Claude API. The Claude API phrases the same failure as `The block is bound to a different conversation`. Use a new session for now, since the affected one can resume after you next upgrade. Both phrases are messages of one error type, `model_request_failed_error`.